# Questions and Answers on Getting Started with `@zoom/rtms`

These answers draw on the SDK Quickstart in the RTMS skill of the partner-built Zoom plugin for Claude. The `@zoom/rtms` package is the official SDK for receiving Zoom RTMS media such as audio, video and transcripts.

**Which Node.js version is required?**
The minimum is 20.3.0, and the quickstart recommends 24 LTS.

**What gets installed?**
One command installs the SDK together with `express`:

```bash
npm install @zoom/rtms express
```

**Does a Video SDK session need different join code than a meeting?**
No. Meetings and webinars are identified by `meeting_uuid` and Video SDK sessions by `session_id`, and `client.join(payload)` takes either one transparently. The webhook event names are the only part that changes from product to product; the protocol is otherwise the same.

**Which audio codec is the default, and what are the alternatives?**
OPUS, which is `codec` value 4, is the default. The others are L16 (PCM) as 1, G.711 as 2 and G.722 as 3. They are chosen through `client.setAudioParams({...})` before joining.

**What does `contentType` control for audio?**
It selects between RTP, value 1, and RAW_AUDIO, value 2.

**Can each participant's audio arrive separately?**
Yes. A `dataOpt` of 2 requests multi-streams, one per participant, whereas 1 requests a single mixed stream.

**Is `duration: 50` a valid audio chunk size?**
It is not. The value is in milliseconds and has to be a multiple of 20, with 1000 as the maximum. Values such as 20, 40 and 1000 satisfy the rule, while 50 and 1020 do not.